**We just hired a new sales rep for our Shopify wholesale business and we already use Velocity. Am I right that the Claude plugin can add the rep and hand over some accounts, or is it only for looking things up?**

You're right, it does more than lookups. The Claude marketplace listing for the Velocity for Shopify plugin says it is used to add and update sales reps, give reps Rep Portal access, assign customers and companies to reps, and set up commission programs. For a new hire, that covers creating the rep in Velocity, granting access to the Rep Portal, and assigning both customers and companies to that person. Setting up a commission program is on the same list of uses.